A `cmek_preserve` event is the record of CMEK content preservation in Access Transparency on Claude Platform. On July 10, 2026, Anthropic clarified that this event is written regardless of who started the preservation, whether a human reviewer or an automated safety pipeline. The same update described two preservation reason codes, `policy_violation_investigation` and `csae_report`, and supplied a filter example along with an example event payload.